**Which categories search for salesforce, outline, snowflake or gong**

To find a connector in the MCP directory for `conversation-intelligence`, the search terms are gong, chorus and call recording. The `data-warehouse` category is searched with bigquery, snowflake and redshift, and `crm` with salesforce, hubspot and crm. Four terms, namely notion, confluence, outline and wiki, make up the list for `wiki-knowledge-base`. These are keyword lists for the `search_mcp_registry` tool, defined in the category-to-keywords mapping of the cowork-plugin-customizer skill in Anthropic's cowork-plugin-management plugin.